Luis debugs browser automation for a real estate listings company. Looking through a log of actions, he sees a tab being closed and wonders whether the model asked for it itself or whether something else triggered it on the model's behalf.

Browser tool use blocks in the Claude platform's beta Messages API have a field for this question. The `caller` field, of type `BetaToolUseCaller`, indicates which party invoked the tool call. There are two possibilities: the model directly, or a server tool acting on its behalf.

```
caller: optional BetaToolUseCaller
```

It appears on blocks such as `BetaBrowserCloseTabToolUseBlock` and `BetaBrowserDoubleClickToolUseBlock`. Because the field is optional, Luis's logging code has to cope with blocks that leave it out. When it is present, recording it next to the tool's `name` shows who invoked each action.